**Cutting cost per task without losing accuracy**

One cent less per task is worth roughly $10K a year to a team that processes a million insurance claims with a Claude API agent. Wrong verdicts on claims, however, are more expensive than what cheaper inference recovers. The Claude Cookbook's cost optimization guide therefore aims for a cost below its baseline of about $0.29 per task while still getting every one of its 10 eval cases right. That near-100% accuracy requirement, taken from the baseline eval and held constant as spending falls, is called the quality bar.